**Q: Someone told me Grok Build and Datadog Agent Observability are both listed in the Claude Marketplace. True? And what do they claim to do?**

True, both are partner products listed in the Claude Marketplace. Grok Build's listing pitches it as a platform for building an AI software factory, and calls it "the platform trusted by the world's most demanding engineering organizations." Datadog Agent Observability's listing says it is for shipping and running production-grade AI agents across the entire app stack. Those descriptions are the listings' own claims. Partner products belong to the "Buy agents and products" part of the marketplace, which sells Claude-powered software from Anthropic's partners.